Output token use can rise after a Claude API integration starts discarding stale reasoning. On a model with preserved thinking, such as Claude Fable 5.1, an edit to content already sent invalidates the `thinking` blocks after it. Once those blocks are removed, the model cannot read that reasoning and works it out again, which may take extra output tokens. The removed blocks themselves carry no charge, so regenerated reasoning is where the cost of `drop_block`, the opt-in dropping behavior, comes from.